**Switching Claude's default between Chrome and the built-in browser**

To make Claude browse by default in your own Chrome through the extension, or in Claude Desktop's own browser, look first under **Where Claude works** in **Settings > Capabilities**. When that's absent, check **Tasks** in **Settings > General**. People whose message box displays **Chat** and **Cowork** have the legacy layout and should open **Settings > Cowork**. The control to find is named **Preferred browser**, and its choices are **Built-in browser** and **Chrome (Claude in Chrome)**.